**After the chat and Cowork merge in Claude Desktop, I'm worried the folder with all my Cowork output is gone. Also, how do I see which folders I gave it access to?**

The folder is still there. In Claude Desktop under the unified experience, where chat and Cowork share one conversation, the folder that Cowork saved its work to appears as **Storage folder** in **Settings**.

The folders you gave Cowork access to are listed under **Trusted folders**, so that list answers your second question. If you're checking what else moved, the model picker and the Code tab didn't: both are in the same places as before.